In a smart-greenhouse assistant, Claude needs the latest sensor summary, such as "24°C, vents open", with every grower question. The developer's tidy habit is to strip the outdated summary from previous turns before each Claude API call so that only the fresh one remains. Cache reads fall as a result.

Prompt caching works by byte-exact prefix match, so deleting text from an old turn invalidates that turn and all that follows. Two rules keep the cache working:

1. Append the per-request status line to the end of the newest user turn, after the last cache breakpoint.
2. On later requests, resend each earlier turn exactly as it originally went out, stale status line included.

The conversation then accumulates old sensor lines, but the cached prefix still matches and is read rather than written again.